**Q: I sent a plain `user.interrupt` to pause the coordinator, expecting its workers to carry on. They got interrupted too. Bug?**

That is the intended behavior. In a Claude Managed Agents multiagent session (beta), a `user.interrupt` event with no `session_thread_id` interrupts every non-archived thread in the session. The primary thread is included, along with the child threads where subagents run, so the event is not a primary-only stop. Pass `session_thread_id` when you mean to target one thread. If the agent has dynamic workflows turned on, separate rules govern what the interrupt does to open workflow runs and their threads, and an interrupt that names the primary thread has the same effect on them.